Adding daily user counts together would count a person twice if they used a connector on two days. The Claude API's beta Get Connector Usage endpoint (`GET /v1/organizations/analytics/connectors`, for Claude Enterprise organizations using a `read:analytics` key) avoids this: when a request gives a date range through `starting_date`, the number of users is an exact distinct count over the entire window, not a sum of days. For a single day, it is the number of distinct users of the connector that day. The field holding this value is `distinct_user_count`.